**README excerpt: why this plugin sometimes omits `eager_input_streaming`**

This plugin lets Claude write long documents through a client tool on streamed Claude API requests. Normally the API holds back each tool-input parameter until it has been generated and validated, so a long document arrives after a silent gap. Setting `eager_input_streaming: true` on the tool removes that buffering, and fragments appear as they are generated. The plugin then validates the finished input against the tool's schema itself, since unbuffered input can be cut off or malformed.

*Platforms where the plugin sets the field.* It is available for all models on each of these:

- Claude API
- Claude Platform on AWS
- Claude Models on Google Cloud (Anthropic managed)
- Amazon Bedrock
- Vertex AI
- Microsoft Foundry

*One exception on Amazon Bedrock.* Older deployments there, namely Opus 4.5 / 4.6, Sonnet 4.0 / 4.5 and Haiku 4.5, have returned a 400 when the field was present. If yours does, turn the option off for that deployment and the plugin sends the tool without the field.

*If you configure your own `base_url`.* The plugin then leaves the field off. It cannot tell what sits at that address, and a proxy or gateway in front of the API may refuse a request that carries it. Turn the option on yourself only after confirming that the upstream is the real API.

With the option on, the tool definition looks like this:

```json
{
  "name": "write_document",
  "description": "Call this when the user asks for a finished document",
  "eager_input_streaming": true,
  "input_schema": {
    "type": "object",
    "properties": {
      "body": {"type": "string", "description": "Full document text"}
    },
    "required": ["body"]
  }
}
```